**What follows a successful Remove Slack Channel call**

Remove Slack Channel, in the beta Claude Tag API for Claude Enterprise organizations, deletes a Slack channel's data in two phases. The channel's settings and Bundle attachments are gone at once. Everything else that the removal covers, such as sessions, memory, and routines, is deleted in the background. From that point on, any request that uses the removed channel's ID returns `404`.